**Getting 401s from my Zoom Meeting SDK Web embed. Where do I look?**

Look at the signature and the credentials behind it. The fast decision tree in the Meeting SDK Web preflight runbook, part of the partner-built Zoom plugin for Claude, maps 401 or signature errors to three suspects: the claims in the backend signature, time skew, and a mismatch in app credentials. The signature here is the Meeting SDK signature/JWT that your backend generates, and the app credentials are the Meeting SDK app's Client ID and Secret. Check what the backend puts into the signature, whether time skew is present, and whether the credentials match the app.